**Go-live sign-off sheet: MCP tunnel on Docker Compose (Claude Enterprise)**

Record the evidence for each line before announcing the tunnel. Run the commands from the deployment directory on the Linux host.

**Line 1: connect token stored**

The token was piped into `sudo install -m 0400 -o 65532 -g 65532 /dev/stdin data/connect-token`.
*Evidence:* `sudo ls -l data/connect-token` reports the current time and more than zero bytes.

**Line 2: stack started**

*Evidence:* `docker compose up -d` was run after line 1.

**Line 3: renewal command tested** (not applicable if you use your own server certificate)

```bash
cd /path/to/mcp-tunnel && docker compose run --rm -T setup renew-cert --output=dir:/data --renew-before=720h
```

Replace `/path/to/mcp-tunnel` with the real path and run it once before scheduling it.
*Evidence:* on a new install, `server certificate not yet due for renewal; skipping`.

**Line 4: Anthropic accepted the token**

```bash
docker compose logs tunnel-client | grep -E "relay authenticated|at capacity"
```

*Evidence:* every route name appears in `relay authenticated` lines, and `at capacity` is absent.

**Line 5: connectors exist**

Each MCP server has one custom connector in claude.ai. Its URL is the route name plus the tunnel domain from the tunnel's page plus the server's path. The `docs` route on `abc123.tunnel.anthropic.com` with path `/mcp` gives `https://docs.abc123.tunnel.anthropic.com/mcp`. On another install of an existing tunnel, the existing connectors satisfy this line.

**Line 6: tool call completed**

Line 4 can't replace this one. Only a tool call through the tunnel shows that the domain and the certificate are correct.